**Q: I send Claude dense charts and diagrams, and the details I care about are tiny axis labels and fine print. How can I let it take a closer look at one part of the image?**

Give Claude a zoom tool. The Claude Cookbook (platform.claude.com/cookbook) shows how in "Giving Claude a zoom tool for reading fine image detail", a November 2025 recipe by Nadine Yasser and Brad Abrams. The tool does two things: it crops a region of the image, and it magnifies that region. Claude can then analyze the enlarged area in detail. The recipe is aimed at charts, documents, and diagrams, which covers your inputs, and it's listed under the Multimodal and Tools categories.